**I lower `task_budget.remaining` after each API call to keep it in sync with usage. That's the intended way to use it, isn't it?**

No, `remaining` is not a per-request counter. In the Claude API's task budgets beta (header `task-budgets-2026-03-13`), the field carries the leftover of an advisory token allowance across a history change made by your client. The spent-token figure you subtract from `total` should change at one kind of moment only: when your code replaces the history by compacting or rewriting it. Between those moments, leave it fixed. The server already counts the tokens in the messages you send. If you decrement `remaining` while resending full history, the model gets an under-reported budget and the countdown falls faster than it should, which makes the loop finish earlier than the budget allows.